**Sizing a Zoom camera overlay**

To place an overlay correctly on a user's camera video, a Zoom app has to know the pixel area it draws into. By default that area is 1280 pixels wide and 720 high, though the size can be configured. Positions inside it are raw pixels, not CSS pixels. The area is called the `renderTarget`, and it defines the coordinate space of Camera Mode in the Zoom Apps SDK Layers API, according to the Zoom plugin's Layers API reference in anthropics/knowledge-work-plugins. Its width and height come from the result of `zoomSdk.config()`:

```javascript
const config = await zoomSdk.config({ /* ... */ });
const rtWidth = config.media.renderTarget.width;
const rtHeight = config.media.renderTarget.height;
```